A sales director complains that yesterday's client call was choppy. Nadia on the help desk wants to find the call, see who joined, and check each person's connection.

The Dashboards endpoints for meetings in the Zoom Accounts API, listed in the Zoom plugin's Accounts reference (a partner-built Claude plugin in anthropics/knowledge-work-plugins), go from broad to narrow:

```
GET /metrics/meetings
GET /metrics/meetings/{meetingId}
GET /metrics/meetings/{meetingId}/participants
GET /metrics/meetings/{meetingId}/participants/qos
GET /metrics/meetings/{meetingId}/participants/{participantId}/qos
GET /metrics/meetings/{meetingId}/participants/satisfaction
GET /metrics/meetings/{meetingId}/participants/sharing
```

The first three list meetings, get one meeting's details and list its participants. `/qos` lists QoS (quality of service) for participants, while `/{participantId}/qos` gets it for one participant. `/satisfaction` (`participantFeedback`) gets post-meeting feedback, and `/sharing` gets sharing/recording details. Nadia uses the single-participant path for the director.